Delivery method decides whether a PDF given to Claude counts as HIPAA eligible. When the document is carried inline, inside the body of a Messages API request, it is eligible. When it is first uploaded and then referenced by an identifier, it is not. That second route is the Files API, whose uploads are named in a `document` block as `{"type": "file", "file_id": ...}`. So the "Eligible" HIPAA status of PDF support on Claude Platform holds for inline Messages API PDFs and excludes Files API PDFs.